**Troubleshooting custom artifacts in Claude**

These entries cover custom artifacts, the interactive pages that Claude builds from scratch for a request.

**I can't find the artifact I built last week.** Look on the Artifacts page in the sidebar. Claude saves the artifact there, and you can open it again from the web, the desktop app or the mobile app.

**My teammate doesn't see my live calendar data in our shared artifact.** This is how connected tools work. An artifact can read from tools such as Google Calendar, Asana or Slack and make changes in them, which needs a paid plan. Each person connects their own tools, even on a shared artifact, and live data comes through that person's connections, not yours. Your teammate needs to connect their own tools.

**People can see details that came from my tools.** Data that Claude copied into the artifact from your tools is visible to anyone who can open the artifact. Check the contents before you share.

**I'm worried a redesign will be worse than what I have.** Choose Duplicate from the artifact's title menu before asking for a big change. You can then compare the two or go back.

**I want people to use Claude inside the page, but I don't know what to configure.** There is nothing to set up. Ask in the conversation to add Claude to the artifact. Each person's use counts toward their own plan, like any other message, so your teammates' activity is counted on their plans.